To receive an MCP access token under an enterprise identity provider (IdP), an MCP client makes a token request to the MCP authorization server and supplies an ID-JAG, which it got earlier from the IdP by exchanging its ID Token. Validation of the ID-JAG is the authorization server's job, and the access token follows that check. This step belongs to the flow of SEP-990, a Model Context Protocol proposal dated 2025-06-04 that does not reflect protocol changes after its finalization.